Logging in the Zoom Realtime Media Streams (RTMS) SDK is adjusted through three environment variables, none of them required. Five levels are available (error, warn, info, debug and trace), chosen with `ZM_RTMS_LOG_LEVEL`. Two output formats exist, progressive and json, chosen with `ZM_RTMS_LOG_FORMAT`. The third variable, which takes a value such as `true`, is `ZM_RTMS_LOG_ENABLED`. These names come from the Zoom plugin's `zoom-rtms` skill in anthropics/knowledge-work-plugins.

```bash
ZM_RTMS_LOG_LEVEL=debug
ZM_RTMS_LOG_FORMAT=json
ZM_RTMS_LOG_ENABLED=true
```